Jamal keeps a note on his desktop containing his state standards and his rules for three reading levels. For each new earth science lesson he opens a fresh conversation in Claude Cowork, pastes the note and uploads the textbook page again.

A project removes that routine. Without one, he has to attach files and restate rules in every new conversation. In a project, the standards and version rules are written once into project instructions, and the unit's textbook pages stay in the project's files. Each page is then one short prompt away from the full set of files, with Opus 5.5 selected in the model picker:

```
Build the deck, three reading handouts, and exit ticket for tectonics-textbook-p218-219.jpg. Use the standards and version rules in project instructions.
```